**Q: Claude Code's telemetry has a PR metric. That's the number of PRs that got merged, correct?**

It isn't. The metric counts pull requests (PRs) that Claude Code creates, regardless of whether they eventually merge. Source control and ticketing systems remain the record of what shipped, so Anthropic advises correlating Claude Code telemetry with GitHub or GitLab and your ticket tracker for the full picture.

Claude Code's OpenTelemetry (OTel) metrics still give you several contribution and productivity measures. You can track or derive code suggestion accept rate, lines of code modified, commits created, PRs created, cost per unit of output, and PRs per user.